**Q: My understanding is that the S&P Global tear-sheet skill only handles publicly listed companies and only produces equity research pages. Is that right?**

No, on both counts. The `tear-sheet` skill in the S&P Global plugin (in Anthropic's anthropics/financial-services repository) works for both public and private companies. It supports four audience types: equity research, investment banking/M&A, corporate development, and sales/business development. The audience shapes the document, so the skill does not pick one silently. Its instruction reads: "If the user doesn't specify an audience, ask." A request such as "make a tear sheet for this private company" should therefore be met with a question about which of the four audiences it is for.